**The Files API and the MCP connector are listed as Messages API features. That means I can't use them with Claude Managed Agents on Google Cloud, correct?**

That inference is mistaken. On Claude Models on Google Cloud (Anthropic managed), the Claude API that Anthropic runs and you reach through a Google Cloud project, some Messages API features also work with Claude Managed Agents. The Files API and the MCP connector are two examples. The MCP connector is a beta feature on this offering.

Only some Messages API features carry over, so don't assume the same for every one of them. For the details on a particular feature, open its page and read what appears under **Availability**.